**Fix forward after a bad round, or roll back?**

*My latest change to a Claude-powered app didn't help the test score, and it even lowered the score on train, the cases I study while iterating. My habit is to patch on top until things recover.*

Roll back first. In an eval hill-climb, a round that regresses on the train split too gets reverted before the next round begins, and further changes shouldn't be stacked on it. The loop depends on knowing which change produced which effect, and layering edits over a regression blurs that. Restore the state from before the bad round, then apply your next idea from there.